Mode 3 of the gap-surfacer skill, in the regulatory-legal plugin of Anthropic's claude-for-legal repository, closes a tracked compliance gap. It takes the `--close` option with a gap ID, followed by a Resolution note:

```
/regulatory-legal:gaps --close GAP-001
Resolution: "Policy updated v2.3, approved [date]"
```

The gap's status changes to closed, and the resolution and close date are recorded. For a user whose Role is Non-lawyer, closing first requires an explicit yes that an attorney has reviewed it.